Clean, readable URLs that contain keywords and lack excessive parameters or depth pass one on-page check. Descriptive alt text on every image, using keywords where relevant, passes another. A third looks at internal linking: whether pages point to related content, whether any orphan pages exist, and whether anchor text is descriptive. All three appear in the search engine optimization checklist of the `/seo-audit` skill, in the Marketing plugin of Anthropic's anthropics/knowledge-work-plugins repository.